An invented division of a bill across jobs looks correct, so nobody comes back to check it, whereas a bill placed on one job with a visible flag can still be fixed. That contrast drives the handling of a multi-job vendor bill whose true split is not known: assign all of it to the likeliest job, mark it unsplit, and state that this was done. Claude receives this direction from the coding rules of the ap-processor skill in Anthropic's small-business plugin.